**The `@mcp.resource()` decorator**

`@mcp.resource()` is the decorator in the MCP Python SDK that creates a resource, a read-only data endpoint on a Model Context Protocol (MCP) server. It takes the resource's URI and a `mime_type` argument that hints at the kind of data returned. The same decorator covers both resource types: direct resources, whose URIs are static, and templated resources, whose URIs include parameters.

```python
@mcp.resource(
    "docs://documents",
    mime_type="application/json"
)
def list_docs() -> list[str]:
    return list(docs.keys())
```